The operations lead at a furniture retailer asks a developer for a spreadsheet of what each claude.ai project cost, plus a way to cap what each employee spends. The developer starts sketching a script against the Usage and Cost Analytics API, whose beta reports by project and project tag serve Claude Enterprise organizations.

Neither request needs that script. For totals or a CSV file without code, claude.ai has the "spend by project or tag" page at `https://claude.ai/admin-settings/usage/projects`, which covers the periods that it offers. Its totals include tags on chats and sessions, while the API's project tag reports count only the key-and-value labels set on projects themselves.

The cap is a separate job: the Spend Limits API sets a spend limit on each member. The project reports become the right choice if the retailer later wants to load per-project usage and cost into its own systems.